Lena, a financial analyst, reports that one long conversation in Claude Desktop on 3P has gone dead: she got an error, and every message since has produced the same one. Her IT contact finds that the company's LLM gateway reports all provider failures to the client as `500`.

The underlying failure was a thinking-block rejection, which a provider can return on models with preserved thinking when the content before a thinking block has changed. In Claude Desktop 18.19841.1 or later, the user sees the error if the gateway turns that rejection into a status code other than `400` or `422`, such as `403` or `500`. The same holds for an error inside a response stream that started with `200`. Each later message in the conversation then fails the same way.

The fix belongs in the gateway: forward the provider's status code and error body unchanged.